**Using Claude through Microsoft Foundry in Ruby**

*We're a Microsoft shop and reach Claude through Foundry. Does the Anthropic Ruby gem handle that? Some of our services use keys and others use Microsoft Entra ID, so I'd like to know about both.*

It does, through `Anthropic::FoundryClient`, which is included in the main `anthropic` gem. With an API key, pass `resource:` and `api_key:` to the constructor:

```ruby
anthropic = Anthropic::FoundryClient.new(
  resource: "your-resource",
  api_key: "your-api-key"
)
```

For Microsoft Entra ID, keep `resource:` and pass `azure_ad_token_provider:` in place of `api_key:`. The Anthropic Ruby SDK can also take the resource and key from the environment: set `ANTHROPIC_FOUNDRY_RESOURCE` and `ANTHROPIC_FOUNDRY_API_KEY` instead of passing constructor arguments.